**Q: I'm writing usage monitoring for a Claude RAG agent with cache breakpoints on tools, instructions, documents and conversation. What should a normal follow-up turn report?**

Suppose the follow-up Messages API request only continues the conversation with a new user message, and the fourth `cache_control` breakpoint moves to that new final message. Claude prompt caching then reports usage as follows:

- `cache_read_input_tokens`: everything cached before, meaning tools + instructions + RAG documents + the previous conversation.
- `cache_creation_input_tokens`: the new user message and the previous assistant turn, which together form the conversation segment now being cached.
- `input_tokens`: near 0, since it counts tokens after the final breakpoint.

The new user message therefore shows up as cache creation in this four-breakpoint layout.